A list of job requirements drafted after the applicants have been reviewed tends to be shaped around the ones who made a good impression. That reverses the proper order and cannot be defended afterward, which is why Claude is told to hold off on resumes until the rubric is in place. The instruction appears in the rubric reference of the hiring-screener skill, one of the skills in Anthropic's Small Business plugin.